Three numbers sit on an analyst's screen at an online language school, and none of them agree. One counts clicks from search results, another counts visits, and a third counts sign-ups. Her director expects a report on what search work has achieved, and she knows that he will ask about the gaps first.

The `sc-click-session-reconciliation` skill addresses this step. It belongs to Search Console Skills, a Claude marketplace plugin by Automations.app. As the listing describes it, the skill explains differences between authorized Search Console clicks, analytics sessions and business conversion events. The order matters in that description: the explanation comes before an SEO (search engine optimization) outcome report is created. For the analyst, that means working through why clicks, sessions and sign-ups differ, then writing up the outcome for her director.